**My config file names the Claude model for each eval arm, so I just log that. Anything else to check before trusting results?**

Logging the config is the thing to fix. The config records what you asked for, so take the model id from the response instead, which verifies serving identity: what actually answered. Next, check the wiring. Confirm that usage fields are present for every individual case, and run on an eval surface that reports those fields. Do this for each arm, meaning each configuration under comparison, before you believe its score or its cost. The response model id and per-case usage serve as wiring receipts, and a result that arrives without them does not count as evidence in a cost-reduction search.